Suppose an agent needs to analyze a CSV or read through source code that lives on your machine. Getting that material in front of the agent in Claude Managed Agents (beta) takes an upload followed by a mount: send the file to the Files API, then attach it to the session so that it appears inside the session's sandbox. The upload produces a file ID, and the mount uses that ID. This Files API route is not the one used on Amazon Bedrock.